**`record["num_sessions"]` raises a KeyError in Python on Claude Code Analytics API data. Where did the field go?**

It's one level down. Productivity figures in each record are nested under `core_metrics`:

```json
"core_metrics": {
  "num_sessions": 5,
  "lines_of_code": {"added": 1543, "removed": 892},
  "commits_by_claude_code": 12,
  "pull_requests_by_claude_code": 2
}
```

In Python, read `record["core_metrics"]["num_sessions"]`, and go one step further for line counts, as in `record["core_metrics"]["lines_of_code"]["added"]`. `num_sessions` is the number of distinct Claude Code sessions that the actor (the user or API key) initiated. The `added` and `removed` values are totals across all files that Claude Code changed. One actor can have several records for a day, so sum them when you need daily totals.